**How to Bring Up a Zoom Rivet Server**

Zoom Rivet is a JavaScript and TypeScript server framework for Zoom integrations. The `rivet-sdk` skill in the Zoom plugin for Claude (partner-built, in anthropics/knowledge-work-plugins) lays out a common lifecycle pattern of seven steps for a Rivet server.

1. **Choose modules and auth models.** The auth model is picked per module, from Client Credentials, User OAuth, S2S OAuth and Video SDK JWT.
2. **Instantiate the clients.** The client, or the clients if there are several, receive credentials, a webhook secret and a per-module port.
3. **Register event handlers.** Handlers are attached with `webEventConsumer.event(...)` or with shortcuts.
4. **Implement API calls.** Requests to Zoom's API go through `client.endpoints.*`.
5. **Start the receivers.** The server starts its receiver or receivers and exposes its webhook endpoint or endpoints, at `/zoom/events`, to Zoom.
6. **Persist state and verify signatures.** Tokens and state are persisted for OAuth workloads, and signature verification is enforced.
7. **Monitor and rotate.** The team watches for module-specific failures and rotates secrets and version in step with the changelog cadence.

In this ordering, the handlers and API calls are written before the webhook endpoint is exposed to Zoom. The module is the recurring unit across the pattern: the auth model is chosen per module in step 1, the port is assigned per module in step 2, and failures are monitored by module in step 7.